A researcher on a subscription plan launched a job in Claude Code that spread work across many parallel tasks to process a large collection of simulation scripts. He expected that, at worst, he would pause until the afternoon. What he got was `You've hit your weekly limit · resets Mon 12:00am`.

He had assumed the weekly allowance drains only over many sessions. In Claude Code, usage counts against the session allowance and the weekly allowance at the same time. A single burst of heavy activity, such as a large workflow fanout like his, can exhaust the weekly allowance before the session window even resets.

Because the weekly limit is shared across all models, changing models won't help him now. Before the next large run, he can type `/usage` to see his plan limits and when each one resets.